`claude_code_self_hosted_runner_poll_errors_total` is the metric in which a Claude Code self-hosted runner counts a malformed work-poll response, under the `transport` kind. A malformed response is one whose body isn't the queue's expected JSON. The runner rejects it, retries on the failed-poll schedule, and keeps serving its live sessions. Before v2.1.246, the runner read such a response as an empty work queue, which could end its live sessions or make it exit. Self-hosted environments are in public beta on Team and Enterprise plans.